Mocking a calendar event takes `title`, `start_iso` and `end_iso`, in ISO 8601 with timezone. A CRM note takes two fields:

```jsonc
// crm.create_note
{"type":"object","required":["entity","note_markdown"],"properties":{
  "entity":{"type":"string","description":"Company/contact name or CRM ID"},
  "note_markdown":{"type":"string"}}}
```

A new issue needs `title` and `description_markdown`, with priority limited to urgent, high, medium or low. A call to the founder's own backend needs `url` and `json_body`, and uses POST unless PUT or PATCH is given. Anthropic's launch-your-agent skill for Claude Code names these templates `calendar.create_event`, `crm.create_note`, `issue.create` and `webhook.post`.